**Q: Which Claude Managed Agents event has the usage data? I've been looking at the status events.**

Look at `span.model_request_end`. In Claude Managed Agents, that is the event on which usage information is reported, so add a case for it in the loop that reads the session's event stream and record usage there.

The status events you were checking serve a different purpose in client code. `session.status_terminated`, and `session.status_idle` with a `stop_reason` other than `requires_action`, tell the loop when to break. Have the stream open before you send the kickoff event (`user.define_outcome` or `user.message`), and collect usage from `span.model_request_end` events as they come in.